A separate project or a separate account sometimes takes the place of the external organization that normally serves end customers (a business's own customers) with Enterprise Frontier Safeguards (EFS). Both kinds of offering, promptable and non-promptable, may run from that same project or account. Which one to use depends on the platform: the separate account is for Amazon Bedrock, and the separate project is for Claude Models on Google Cloud (Google managed).